`-F "file=@path/to/file.txt"` is the cURL argument that carries an upload to Claude Platform. It fills a form field named `file` from the local path and is posted to `https://api.anthropic.com/v1/files`:

```bash
curl -X POST https://api.anthropic.com/v1/files \
  -H "x-api-key: $ANTHROPIC_API_KEY" \
  -H "anthropic-version: 2026-10-21" \
  -F "file=@path/to/file.txt"
```

Since this is a form request and not a JSON one, it leaves out `Content-Type: application/json`, a header that the common Claude Managed Agents header set contains.